Choosing both the name and the content type of an upload replaces the defaults of the Anthropic Go SDK, which are an empty name and `application/octet-stream` for a reader that supplies neither. This works for a file from `os.Open()` as well as for a `strings.NewReader(...)`. The reader is wrapped with the `anthropic.File()` helper, followed by the name and the type, and the metadata from `client.Files.Upload()` carries the `ID`:

```go
fileMetadata, err := client.Files.Upload(context.TODO(), anthropic.FileUploadParams{
	File: anthropic.File(strings.NewReader(`{"done": true}`), "status.json", "application/json"),
})
if err != nil {
	panic(err)
}
fmt.Println(fileMetadata.ID)
```